For a warm-up to lower first-request latency on the Claude API, the prompt cache entry that it writes must be one that real calls can read. Since thinking and effort settings are rendered into the prompt, the `max_tokens: 0` warm-up has to repeat both. If real Python calls pass `output_config={"effort": "high"}`, the warm-up passes it too, along with their `thinking` value. This exact mirroring is possible when the traffic uses adaptive thinking, `thinking={"type": "adaptive"}`.